Rewriting a large Claude Code transcript file to recover less than a tenth of its size no longer happens as of October 9, 2026. When the amount that would be freed is below 10% of the file, the rewrite does not take place. Claude Code 2.1.296 delivered this as an improvement to `CLAUDE_CODE_TRANSCRIPT_LOCAL_GC`.